A fiction-writing tool has a "quote the assistant" button that copies an earlier reply's content blocks into the user's next message. Occasionally that request fails with a 400 error, and the copied content includes this block:

```json
{"type": "redacted"}
```

In Claude Managed Agents (beta), message content in agent events can include a `redacted` block. It is a placeholder for content withheld by Anthropic model policy, and it has no fields besides `type`, so there is no text to read from it.

Such blocks appear only in content that the platform emits. If a user event includes one, the API rejects it with a 400 error. The fix has two parts: drop any `redacted` block before building a `user.message` from earlier output, and make the renderer handle a block that has nothing to display.